**How a company unlocks Anthropic's ZDR eligibility list**

Access to Anthropic's eligibility list for end-customer zero data retention (ZDR) depends on an acceptance step, and the list isn't available until that step is done. Identify the Claude Platform organization that creates your user profiles, and have one of its admins open the Verification Portal and go to **Programs**. What the admin accepts there, on the company's behalf, is the set of terms named Platform Zero Data Retention terms.